A build engineer runs a nightly script that fetches a dated copy of the Model Context Protocol (MCP) Tasks specification from the default branch of `ext-tasks`. The script expects the dated folder directly under `specification/`, and one night it finds nothing there.

The layout comes from SEP-3392 (Extension Lifecycle, a Final MCP process proposal created 2026-09-25). Dated snapshots and `draft/` directories that sat directly under `specification/`, as in `ext-apps` and `ext-tasks`, move under the extension's own directory inside its stage directory. For Tasks, classified Beta, an example is:

```
specification/beta/tasks/2026-07-28/
```

She points the script at the new path. GitHub does not redirect moved paths, so old default-branch links break, while links to a tag or commit keep working. The repository name, the extension identifier and its wire behavior are unchanged.